**Keeping the profile ID in your customer record**

To avoid duplicate records for one customer, your back end should look for a saved profile ID before it creates anything. Code that creates a record on every link button click would produce a fresh one per click, even when your own customer ID in `reference_id` stays the same. That is how user profile creation works on the Claude API: each create request yields a new profile. Linked billing (Claude Platform OAuth, beta) therefore calls for creating the profile once and storing its ID alongside the customer.